**Revising `task_budget` on a later request**

`task_budget` is the advisory token allowance for a Claude agentic loop (Messages API beta, header `task-budgets-2026-03-13`), and it can be replaced mid-task, for example when the user requests additional work. Send the new object in the top-level `output_config` of the next request. Java and PHP use `taskBudget` in `outputConfig`; C# and Go use `TaskBudget` in `OutputConfig`. The budget is rendered into the prompt, so prompt cache entries made under the earlier value will not match. In Python:

```python
output_config = {
    "task_budget": {"type": "tokens", "total": 150000},
}
```